GitHub credentials in Anthropic-hosted Claude Code cloud sessions are stored encrypted on Anthropic's servers and never enter the session's virtual machine (VM). The VM can still communicate with GitHub: its GitHub traffic goes through an Anthropic proxy, and the proxy attaches the credentials on the server side. The session therefore works with GitHub without the credentials being placed in the VM.